Universal genome delivery vehicles, antibodies that reach intracellular (not just extracellular) targets, and AI that predicts which perturbations would bring cells to a desired state share a trait: each would enable many questions rather than answer a single one. Anthropic's Bio-Research plugin uses these three as examples for an ideation prompt that asks a scientist what platform would transform how their field asks questions. The prompt is the sixth intuition pump of the plugin's scientific-problem-selection skill, titled "Create a Technology Platform."